An estimator who reads "bid" on one pass and "no-bid" on the next should be told that the call reversed and what caused it. A silent reversal between two readings is held to be worse than either version of the recommendation. For that reason, whenever a customer's answer to an open question turns the bid/no-bid recommendation around, Claude is instructed to state the change and the reason openly. The rule belongs to the `customer-inquiry-intake` skill of Anthropic's Claude for Manufacturing plugin.